**Q: Our team points Claude Code at an internal proxy using `ANTHROPIC_BASE_URL`. Will the advisor work through it?**

That depends on the proxy. When Claude Code runs through an LLM gateway configured with `ANTHROPIC_BASE_URL`, the advisor's availability turns on whether the gateway forwards the request intact to the Anthropic API. The advisor is a deprecated server tool: it runs on Anthropic's infrastructure and lets Claude consult a second, typically stronger model at key moments. A gateway, or the service upstream of it, might not recognize the advisor tool. Check with whoever operates your gateway whether requests reach the Anthropic API unmodified. The advisor's other requirements, such as a supported main model, still apply behind a gateway.